Posting to a channel or a direct message, replying inside a thread, and modifying or removing a message are all tasks that a Zoom integration can do as a user. So are retrieving the user's channels along with their metadata and creating new public or private channels from code. The `build-zoom-team-chat-app` skill, part of the Zoom plugin in Anthropic's knowledge-work-plugins repository, names these as the key features of the Zoom Team Chat API.